**A proxy that asks for a username and password**

An insurance claims team installs an MCP tunnel for Claude Enterprise with Helm, so that Claude can call a claims-status MCP server. The company's outbound proxy demands a login, and the developer's first draft embeds the username and password in the proxy URL.

When the HTTP forward proxy requires credentials, the preferred solution is a rule on that proxy that lets the tunnel stack through without them. The developer asks the network team for such a rule.

On Helm, credentials must stay out of the `HTTPS_PROXY` address, because the pod spec and the Helm history both store it. The entry in `values.yaml` holds only the plain address, shown here for the setup component:

```yaml
setup:
  extraEnv:
    - {name: HTTPS_PROXY, value: "http://proxy.example.corp:3128"}
```

The tunnel client gets the same credential-free entry under `tunnel.client.extraEnv`.